**Writing BigQuery query output to a table that already has data**

A BigQuery query job left at its defaults fails when the destination already holds data, because the default write setting is `WRITE_EMPTY`. The alternatives are `WRITE_TRUNCATE` and `WRITE_APPEND`, and the field that selects among the three is `writeDisposition`. Creation has a separate setting that defaults to `CREATE_IF_NEEDED` and can be changed to `CREATE_NEVER`. The bigquery-api skill of claude-tag-plugins documents that second field as `createDisposition`, and both live inside `configuration.query`.

```json
"writeDisposition": "WRITE_APPEND",
"createDisposition": "CREATE_NEVER"
```